**Q: I pay for Claude through my iPhone. If I'd won the Claude 4 Invite Contest, would the free months have just shown up on my Apple subscription?**

They would not have been added to it. Winners of the Claude 4 Invite Contest who subscribed on iOS had to cancel their App Store subscription first. The cancellation was needed so that the free month credits for the prize, four months of the Max plan for the Claude apps, could be applied.

The rest of the claim process was the same as for other winners. An email arrived after the contest period ended with instructions for claiming the reward, and the winner had 72 hours to respond with the requested information.